**Need to set speed and the inference region on an agent in Claude Managed Agents. I can't find top-level fields for either one.**

Both belong inside `model`. On a CreateAgent body in Managed Agents (beta, header `managed-agents-2026-04-01`), `model` is required and comes in two shapes. The short one is a bare string like `"claude-opus-5-6"`. The long one is an object of the form `{id, speed?, effort?, inference_geo?}`.

In the object, `id` names the model, and `speed`, `effort` and `inference_geo` (the inference geography) are each optional, so you include only the ones you want to set. With none of them set, it looks like this:

```json
"model": { "id": "claude-opus-5-6" }
```

Add `speed` and `inference_geo` next to `id`. Agents that need none of the three settings can keep the string.